**Claude Approvals evaluated a dozen pull requests today and our Inference hooks endpoint stayed silent. Misconfigured?**

Silence is expected there. Inference hooks send a Claude Enterprise organization's governed requests to its AI security server, but some features that Anthropic runs for you make their own model calls, which aren't governed requests and aren't sent. These include Claude Approvals (beta), Claude Security scans (beta), Code Review (research preview) and smart reports. Your organization sees the results of those calls, not their transcripts.

Claude Approvals evaluates GitHub pull requests, including runs of the custom classifiers that your repositories define. The pull request content, classifier prompts and tool calls in those model calls all stay off your endpoint.